A remote session transcript, which Anthropic's Compliance API returns for sessions in the cloud such as cloud Cowork sessions, comes with two cautions. First, it is not a full copy of Claude's input, because some messages that Claude received are left out. Second, the `user` role does not guarantee a human author, since not every `user` message is from a person.